**Why a printed API key looks wrong inside the agent's container**

If an agent in Claude Managed Agents inspects an API key from within its sandbox and finds a stand-in string, nothing is broken. The platform keeps the actual key out of the sandbox and swaps it in as the outbound request leaves, a step called substitution at egress. To get this handling for a key that the job uses, store it as an `environment_variable` credential.